Each thinking title in a Claude Messages API stream gets a `thinking_delta` of its own, wrapped in a `content_block_delta` event, and finishes with a newline. A title is a short status line about Claude's current work, available in beta with the `thinking-display-titles-2026-12-01` header.

```sse
event: content_block_delta
data: {"type":"content_block_delta","index":0,"delta":{"type":"thinking_delta","thinking":"Outlining the bulk copy and change capture step.\n"}}
```

An interface should display the most recent title and ignore any event in which the `thinking` string is empty.